**Decision guide: which skill in Handsontable Skills fits a request**

Handsontable Skills, a plugin in the Claude marketplace, includes exactly two skills: `handsontable` and `hyperformula`. The questions below match a user's request to the skill intended for it.

1. **Is the user asking about Handsontable DataGrid?** The `handsontable` skill is meant for any such question. Handsontable DataGrid is a JavaScript data grid with spreadsheet-like UX.

2. **Does the request contain one of the grid's trigger terms?** Triggers for `handsontable` include mentions of "handsontable", "HotTable" and "data grid". A user who writes about HotTable without spelling out the full product name has still used a listed trigger.

3. **Is the user working with HyperFormula?** That case belongs to the `hyperformula` skill. HyperFormula is a headless, open-source spreadsheet calculation engine in TypeScript.

4. **Does the user write only "HF"?** HF is the short form of HyperFormula, and a mention of either name is one of the occasions for using `hyperformula`.

**Questions about the listing itself**

Someone deciding whether to add the plugin may want to know where it is filed and who it comes from. Handsontable Skills appears in the marketplace categories Code and Databases. Its developer tier is Verified, the label for plugins that come from developers whose identity Anthropic has verified.